**Field reference: the error `tool_result` for unparseable Claude tool input**

*Purpose.* Under fine-grained tool streaming (`eager_input_streaming`) on the Claude Messages API, the input accumulated for a tool call may be invalid or incomplete JSON. The application has nothing it can execute, so it returns this content block to inform Claude of the failure.

| Field | Value | Notes |
| --- | --- | --- |
| `type` | `"tool_result"` | Marks the block as a tool result. |
| `tool_use_id` | For example `toolu_01A09q90qw90lq917835lq9` | The ID of the call that failed. |
| `is_error` | `true` | Flags the result as an error. |
| `content` | A string | The serialized wrapper `{"INVALID_JSON": "<the unparseable input you received>"}`. |

*Construction in Python.*

```python
import json

def invalid_input_result(tool_use_id: str, raw_input: str) -> dict:
    return {
        "type": "tool_result",
        "tool_use_id": tool_use_id,
        "is_error": True,
        "content": json.dumps({"INVALID_JSON": raw_input}),
    }
```

Truncated input such as `{"city": "Par` contains quotation marks. `json.dumps` escapes them, along with other special characters, whereas gluing strings together would leave them raw.

*Rationale for the wrapper.* A tool result's `content` is not required to be JSON. Placing the raw string under a single key serves two ends anyway. It removes any ambiguity for Claude about the fact that invalid JSON was received, and it preserves the original input so that a developer can inspect it later.

*Exclusion.* This block is not the answer for a strict tool call whose content block stays open. The application omits such a call from its next request and sends no error result for it.